**Q: Doesn't Claude Code's self-hosted Agent Proxy block dangerous cloud API calls automatically? I figured that made tight IAM permissions optional.**

The blocks exist, but they're off by default. Before you add an AWS or Google Cloud identity entry to the self-hosted Agent Proxy's secrets file, turn them on with this environment variable:

```
SELF_HOSTED_AGENT_PROXY_BLOCK_DANGEROUS_CLOUD_CALLS=all
```

If sessions need calls that `all` blocks, set the variable to a list of block types instead.

Even when on, the blocks are best effort. Rely on the identity's permissions as the limit, because by default sessions can make the calls that identity has permission for on the entry's listed hosts, including writes and secret reads.